The fast-response sequence for Claude Sonnet 5.6 on the Messages API has three rungs, and their order is fixed. Rung one is setting effort, the parameter that governs how much the model thinks, to `low`. Rung two applies when replies are still too slow: prompt the model to think less, accepting that quality can fall, particularly on tasks that need reasoning. Rung three is Claude Sonnet 5.5 with thinking off, and it is reserved for cases where neither earlier step is fast enough. The sequence exists because Claude Sonnet 5.6 can't disable thinking, and thinking takes time.